Take a self-hosted Claude Managed Agents session that was created before both the backup and an upgrade, and that ran again after the upgrade. In a redeploy of 0.16.x or earlier, its `/workspace` files are at risk, because that operation endangers every session that ran post-upgrade, regardless of creation time. In a database restore, the test is different: the sessions that can lose files are those created since the backup. Whichever operation you perform, protect the files that you want by saving a separate `.tar` file per session.